**We pin our default models on Vertex, and Claude Code seems to misjudge whether they support effort or thinking. Can we override that? A friendlier name in the picker would help too.**

Claude Code 2.1.84, released March 26, 2026, added environment variables for both. The `ANTHROPIC_DEFAULT_{OPUS,SONNET,HAIKU}_MODEL_SUPPORTS` variables, one each for Opus, Sonnet and Haiku, override effort/thinking capability detection for pinned default models. They apply to the third-party platforms Bedrock, Vertex and Foundry, so your Vertex setup is covered.

For the label, the same release added `_MODEL_NAME` and `_DESCRIPTION` variants of these variables. They customize the label shown in the `/model` picker. Confirm with `claude --version` that your team has 2.1.84 or later.